**Q: My laptop went to sleep in the middle of a Code session in Claude Desktop. Do I have to restart the work by hand?**

Usually not. Claude Desktop v1.25927.0 (2026-08-04) added automatic resume for Code sessions that get interrupted when the computer goes to sleep. The app picks the session up again without your help whenever that is safe. A banner with a manual Continue button appears only when resuming isn't safe, and then the decision to go on is yours. In that case you can also continue the session in the cloud instead of resuming it on your own computer.